Admins setting up Claude for an organization who want to extend it can read about the feature meant for that purpose, which is connectors. The Help Center has an article devoted to connectors and another devoted to enterprise search. Both appear in Claude Academy's admin reference list, alongside articles on identity, access security, usage analytics, billing, and project sharing.